Each morning a farm cooperative's Python script turns grain prices into a bulletin for members. Its author has written `fetch_okta_token()`, which returns an Okta access token string, and was about to hand-code the swap for Anthropic credentials.

The Anthropic Python SDK handles that swap through Workload Identity Federation, which trades an identity provider's JWT for a short-lived Anthropic access token. The function itself, uncalled, goes into `WorkloadIdentityCredentials`:

```python
import os
import anthropic
from anthropic import WorkloadIdentityCredentials

client = anthropic.Anthropic(
    credentials=WorkloadIdentityCredentials(
        identity_token_provider=fetch_okta_token,
        federation_rule_id=os.environ["ANTHROPIC_FEDERATION_RULE_ID"],
        organization_id=os.environ["ANTHROPIC_ORGANIZATION_ID"],
        service_account_id=os.environ["ANTHROPIC_SERVICE_ACCOUNT_ID"],
        workspace_id=os.environ.get("ANTHROPIC_WORKSPACE_ID"),
    ),
)

message = client.messages.create(
    model="claude-opus-5-6",
    max_tokens=1024,
    messages=[{"role": "user", "content": "Write today's wheat price bulletin."}],
)
```

The IDs name the federation rule that matches the Okta token, the Anthropic organization, the service account and the workspace. Once the client is built, `client.messages.create(...)` works as usual. `fetch_okta_token` should return a fresh token every time it is called.